A value of `0` for the insertion point means the start of the file, while a value such as `7` puts the new text after line 7. That number is `insert_line`, which Claude sends together with `insert_text` and `path` when it uses the `insert` command of the Claude API's text editor tool:

```json
{"command": "insert", "path": "src/app.py", "insert_line": 0, "insert_text": "import json\n"}
```

Reading works with fewer inputs: the `view` command needs a `path` and may also carry an optional `view_range`. Both commands belong to `text_editor_20250728`, whose `path` is untrusted and must stay inside the project root.